**I'm wary of bots touching my branches. If I use the claude-quickstarts PR review crew, it'll push its fixes and merge once it's satisfied, right?**

No. The pull request review crew, the set of Claude agents in `pr-review-crew/` of the anthropics/claude-quickstarts repository, never merges and never pushes to the author's branch. What it leaves on a pull request is one comment. That comment carries a risk rating and a fix for each proven bug, meaning a bug that the crew's verifier agent demonstrated with a failing test. The decision about what merges stays with a person.